**Pre-launch checklist for an application that uses Claude's bash tool**

Claude does not execute anything when it uses the Claude API bash tool (`bash_20250124`). It names a command, and your application runs whatever was named. Confirm each item below before real users reach the integration.

1. **The session is isolated.** It runs in an environment such as a container or a virtual machine, under the least-privileged user that can do the work. Every requested command counts as untrusted input.
2. **Commands are validated first.** The check is an allowlist, a set of commands that are explicitly permitted. A blocklist is the wrong choice, since it misses any command that its author failed to anticipate. Validation adds to isolation and does not replace it.
3. **The shell process has resource limits.** CPU, memory and disk are all capped, for example with `ulimit`.
4. **Every command and its output are logged**, so that you can audit what ran.
5. **The logs go somewhere lasting.** A Python setup such as the line below writes to `stderr` by default. Direct the records to a file or to your logging pipeline in order to keep them.

   ```python
   logging.basicConfig(level=logging.INFO, format="%(asctime)s %(message)s")
   ```
6. **Records can be traced to requests.** Each one includes whatever links it to the request in your application, such as the end user and the `tool_use_id`, the identifier that pairs a result with Claude's request.
7. **Secrets are removed on the way out.** Credentials and other secrets are redacted from command output before it is placed in the `tool_result` for Claude.